To display or log what an advisor model recommended, an application has to read a different place depending on the Claude API product. The advisor is the model that gives strategic guidance to the one doing the task, a beta capability. With the Messages API, the response carries the guidance in `advisor_tool_result` blocks. With Claude Managed Agents, the application follows the session's event stream instead, because advice arrives there as thread events.